Priyanka, an analyst at an advertising agency, has been asked to review a client's ad accounts and report on what she finds. Her job is to look, not to edit, so she wants to know which tools of the Toffu plugin Claude can use without altering anything.

Toffu, a Claude marketplace plugin that connects Claude to ad accounts and analytics, lists these tools as read-only:

- get_account_context
- query_campaign_performance
- list_entities
- list_campaigns / list_ad_sets / list_ads
- api_request
- creative_report
- account_health
- get_task_result

The name api_request might sound as if it could send any kind of request, but Toffu's listing limits it: "reads only, writes are refused." A review that stays within these tools does not change the client's accounts. Toffu lists the tools that can make changes as a separate group, which includes the propose_* tools, apply_change and apply_write.